**Organization default design system: prerequisites in Claude Artifacts**

The organization default is the design system preselected when users start a new artifact on Claude Team and Enterprise plans. A design system qualifies only after it has been shared with everyone in the organization. If it belongs to someone else, an Owner or Primary Owner can't share it with everyone until its creator invites them through the Share dialog at the highest access level.